**A one-line tweak that removed the whole prompt**

An engineer building a contract-drafting agent on the Claude API wanted its automatic conversation summaries to keep clause numbers. He added a single sentence asking for that and assumed it would be appended to the built-in summarization prompt.

It is not appended. The `instructions` parameter of the `compact_20260112` compaction edit completely replaces the default prompt. Once he supplies his own text, he is responsible for the full framing: what to summarize, what to preserve and how to wrap the result. A fuller version looks like this:

```python
context_management={
    "edits": [{
        "type": "compact_20260112",
        "trigger": {"type": "input_tokens", "value": 150_000},
        "instructions": (
            "Summarize this drafting transcript so work can continue. "
            "Record state, next steps and every clause number. "
            "Wrap the summary in <summary></summary>."
        ),
    }]
}
```

The default prompt is a useful starting point for writing such a replacement.